**Our Anthropic federation rule says `system:serviceaccount:reports:*`, but only the `summarizer` service account should reach Claude. The cron jobs in `reports` shouldn't. What do I change?**

Drop the asterisk and spell out the account name. In a Workload Identity Federation (WIF) rule, `subject_prefix` is compared with the `sub` claim of the Kubernetes token, which has the form `system:serviceaccount:<namespace>:<name>`. A trailing `*` makes it a prefix match. The complete value without `*` pins the rule to one namespace and one service-account name:

```json
"match": {
  "subject_prefix": "system:serviceaccount:reports:summarizer",
  "audience": "https://api.anthropic.com"
}
```

The namespace-wide form that you have now is appropriate only when every service account in `reports` should map to the same Anthropic service account.